Access Transparency does not spread from one workspace to the rest. Enterprise Frontier Safeguards and Enterprise Data Controls (in beta on Claude Platform) turn it on for one workspace at a time, so only that workspace gets records of Anthropic personnel viewing its data. Your other workspaces get no records unless Access Transparency is on for your entire organization. This holds on Claude Platform, Claude Platform on AWS, and Claude Models on Google Cloud (Anthropic managed).